Before Claude reads a Skill's full instructions, it has two pieces of information about that Skill in context: a label, and a statement of what the Skill does and when to use it. An author must supply both; neither is optional. The label goes in the `name` field and the statement in the `description` field, and these are the two required fields of the YAML frontmatter in an Agent Skill's `SKILL.md` file.